**Reacting when a content block opens, grows or closes (C# streaming)**

*Hello! My chat window should behave differently when a piece of Claude's reply begins, when more of it arrives, and when that piece is done. Does the C# SDK let me tell those moments apart?*

It does, through the content block events. In the Claude API C# SDK every streamed event is a `RawMessageStreamEvent`, and it has three methods for picking out content block events:

- `TryPickContentBlockStart`
- `TryPickContentBlockDelta`
- `TryPickContentBlockStop`

The middle one picks a delta, meaning an incremental piece of the block, as in `streamEvent.TryPickContentBlockDelta(out var delta)`. Use these events to drive the window, but don't assemble the final `Message` from deltas, because the SDK builds that for you. The shorter `TryPickStart`, `TryPickDelta` and `TryPickStop` are different methods.